**Q: My Python agent needs to save a file. What arguments does Claude send when it calls the tool that writes files?**

In the Python Agent SDK, the tool is named `Write`, and its input has two string keys. `file_path` is the absolute path of the file to write, and `content` is the text that goes into that file. Neither key is optional. A typical input looks like this:

```python
{
    "file_path": "/home/dev/project/notes.md",
    "content": "# Notes\n",
}
```

Mind the naming. The path key on the input side is `file_path` in snake case, and it holds an absolute path such as the one above, not a path relative to the working directory.